# Three ways work reaches Claude in maintenance: a comparison

The Maintain stage of Anthropic's AI-native SDLC playbook, written by Louis Claxton and dated August 21, 2026, describes three entry points for work.

| Entry point | What starts it | Reason for it |
|---|---|---|
| Control band | A metric crosses a threshold set in standard deviations | A script watches the metric and calls Claude on a breach |
| Recurring scan | A schedule, with no human invoking it | A scan's result goes stale |
| Claude Tag | A channel message or ticket | Each new incident gets a first responder |

**Control bands** are defined in config. The playbook's example `bands.yaml` sets `metric: ci_test_failure_rate`, `baseline: rolling_30d` and `rules: western_electric`, with these tiers:

```yaml
tiers:
  1sigma: { action: log }
  2sigma: { action: diagnose,
            tools: "Read,Grep,Bash(gh run view *)" }
  3sigma: { action: propose,
            routes: [pull_request, runbook:rollback-deploy] }
```

**Recurring scans** replace scanning as a pre-release or pre-audit event. The playbook reasons that a scan describes one codebase under one model, that code changes weekly, and that each model generation catches vulnerabilities the last one missed. Findings pass through the same gates as other changes.

**Claude Tag**, available in Slack as of the playbook's date, makes Claude a channel member under its own identity. Anyone in the channel can guide the response, and the history adds to auditability. In the on-call pattern, Claude checks through MCP that the metric has returned to baseline, confirms this in the thread, and writes the post-mortem to a version-controlled lessons file for future investigations.

Claude Tag also handles non-incident work, whether it is tagged on a ticket over MCP or asked in the channel. Small, well-bounded fixes arrive as PRs through the review gate. Larger items become `intent.md`, the Stage 1: Plan document, and the loop begins feeding itself.